Context and conversations once failed to carry over between the browser and the Claude apps, because a session in the browser's side panel was separate from the sessions in those apps. This was how Claude in Chrome, Anthropic's browser extension, worked before August 12, 2026, the date on which Anthropic announced that the side panel had become a Claude Cowork session.